**Q: At `low` effort, Claude Sonnet 5.5 keeps asking me to approve plans mid-coding task. Fix?**

At `low` and `medium`, it sometimes confirms a plan, asks something it could answer itself, or halts after one part. Try higher effort first. Otherwise, add this to the system prompt:

```text
Keep working until everything the user asked for is done, and only stop to ask when you can't go on without the user or before a risky step.

When the work the user asked for is done and checked, stop and report. Don't add features, tests, files, docs, or refactors that weren't asked for. If you think one would help, mention it at the end instead of doing it.
```

Sessions at those levels then run longer and cost more. Keep your own rules about risky or irreversible actions in the system prompt, since this text doesn't replace them.